`rmcp` is the Rust MCP SDK to install beside the Anthropic SDK, whose client-side MCP helpers turn a Model Context Protocol server's tools into tools that a Claude Managed Agents (beta) worker can run. Other languages have their own package:

```text
Rust        cargo add rmcp --features client,transport-streamable-http-client-reqwest
Ruby        bundle add mcp faraday event_stream_parser
PHP         composer require mcp/sdk
C#          dotnet add package ModelContextProtocol
Java        com.anthropic:anthropic-java-mcp
Go          go get github.com/modelcontextprotocol/go-sdk
TypeScript  npm install @modelcontextprotocol/sdk
```

The prebuilt `EnvironmentWorker` is limited to Python, TypeScript and Go.